A shared request builder needs a leaner variant for summaries in on-demand compaction, the Claude API beta under `compact-2026-09-04`. Controls that shape a reply are pointless there and get rejected: `stop_sequences`, `output_config.format` (Ruby `output_config.format_`), and `tool_choice` set to type `any` or `tool`. Java and PHP write these `stopSequences`, `outputConfig.format` and `toolChoice`; C# and Go write `StopSequences`, `OutputConfig.Format` and `ToolChoice`. One more field must go because it can't be combined with this feature on one request: `context_management` (`contextManagement` in Java and PHP, `ContextManagement` in C# and Go).